**Why a long-running Claude agent gets more expensive each turn**

A screenshot that helps an agent choose one click has served its purpose after that click, and so has the thinking block that led to a tool call. Unless something intervenes, both remain part of the input on each later turn of a multi-turn agent on the Claude API, so spend compounds as the loop continues. Anthropic's cost optimization cookbook calls the work of bounding this buildup agent-loop efficiency, one of the cost levers on its checklist.